Anthropic's calls to your key show up in your cloud provider's audit log once an attached customer-managed encryption key (CMEK) takes effect on a Claude Platform workspace. Getting there involves clicking **Save**, ticking the box that confirms you have read the CMEK documentation, and clicking **Confirm**, after which the Claude Console displays **Workspace settings updated.** This can't be undone. The sequence starts on the Data retention page, where you select the workspace and then pick the key under **Encryption key**.